**What trust policy does an IAM role need so Claude Tag can sign in to it?**

Use the policy below. Replace the account ID with yours; the rest of the provider ARN is the same for every account. Replace the `sub` value with your **Subject prefix**, copied from the **Connect an AWS role** dialog, followed by `*`.

```json
{
  "Version": "2012-10-17",
  "Statement": [
    {
      "Effect": "Allow",
      "Principal": {
        "Federated": "arn:aws:iam::123456789012:oidc-provider/identity.anthropic.com/agents"
      },
      "Action": "sts:AssumeRoleWithWebIdentity",
      "Condition": {
        "StringEquals": {
          "identity.anthropic.com/agents:aud": "sts.amazonaws.com"
        },
        "StringLike": {
          "identity.anthropic.com/agents:sub": "wimse://identity.anthropic.com/org/org_01Hx7rQkPzT9sN3mVbJw2eYd/agent/*"
        }
      }
    }
  ]
}
```

Keep both conditions. The `aud` condition checks the token's audience, and the `sub` condition limits the role to your organization's agents. Both condition keys start with `identity.anthropic.com/agents:`, which is the issuer without `https://`.